Top-level automatic caching works best in a Claude API agent loop as one half of a pair. It handles the tail, the part of the conversation that grows each turn, while a single explicit `cache_control` breakpoint covers the static prefix at the start of the request. That combination is the robust shape for agent loops. Automatic caching used by itself carries a risk: in some cases it is a pure surcharge, adding cost and returning no savings.